**Is `identity_token_provider` spelled the same in every Anthropic SDK?**

*We federate AWS workloads to the Claude API from Python and are porting services to other languages. I assumed the option just becomes camelCase everywhere.*

That assumption only holds for TypeScript. In Workload Identity Federation, the workload gives the SDK an identity token (such as one from AWS STS `GetWebIdentityToken`) to exchange for Claude API access, and each Anthropic SDK names the option that supplies it differently:

| SDK language | Option |
|---|---|
| Python | `identity_token_provider` |
| TypeScript | `identityTokenProvider` |
| PHP | `identityProvider` |
| C# | `IdentityTokenProvider` |
| Go | `option.WithFederationTokenProvider()` |
| Java | `IdentityTokenConfig` |
| Rust | `.identity_token()` |

PHP is easy to mistype, since its name has no "Token" in it. Where the option accepts a token provider, the SDK calls STS again at each refresh.